When a search for QuickBooks in Claude's Plugins page comes up empty, two conditions are worth checking. The first is location: the user needs to be in the United States. The second applies to Team and Enterprise plans, where the plugin and connector have to be added by an Owner or Primary Owner before anyone else can use them. These are the availability rules for Intuit QuickBooks in Claude, which otherwise covers every Claude plan on web and desktop, with certain features tied to the QuickBooks plan.